**Q: We already have a Cloud Storage bucket sitting around. Can I give its name when I register customer-owned storage for Claude's Enterprise Frontier Safeguards? And are there naming rules?**

Pick a new name instead. For Google Cloud customer-owned storage in Enterprise Frontier Safeguards (beta), a Terraform file from the Claude Console creates the bucket, so the `provider_config.bucket_name` you send to the Admin API when registering the External Storage (Anthropic's record of the bucket) must be new.

The name has to meet these rules:

- It is 3 to 63 characters long.
- It uses only lowercase letters, digits, and hyphens.
- Its first and last characters are each a letter or digit.
- It doesn't begin with `goog`, and `google` appears nowhere in it.

A name like `acme-claude-retention` satisfies all four.